Storm season is coming, and a water utility's developer wants her outage-summary agent to report what it has found before its token allowance runs out instead of breaking off mid-lookup. She picked Claude Opus 5.6. Her infrastructure group has offered a slot on Microsoft Foundry (hosted on Azure).

She needs task budgets, a beta Messages API feature that gives the model an advisory token total for its whole agentic loop (`output_config.task_budget`, header `task-budgets-2026-03-13`). For Claude Opus 5.6 the listed platforms are the Claude API, Claude Platform on AWS, Claude Models on Google Cloud (Anthropic managed and Google managed) and Microsoft Foundry (hosted on Anthropic).

The offered slot does not match. Foundry hosted on Azure lists only three Opus models for task budgets: Claude Opus 5.5, Claude Opus 5 and Claude Opus 4.8. She either keeps Claude Opus 5.6 on one of the other platforms or takes the slot with one of those three.